A product manager at a small software company sees her engineers spending their weeks on infrastructure upkeep while planned features wait. She also expects model costs to climb as usage grows.

Anthropic's case study on Praxis AI covers both pressures. Praxis builds digital twins of professors with Claude in Amazon Bedrock. According to the case study, Amazon Bedrock's pay-as-you-go pricing optimizes Praxis's token costs as usage grows and reduces infrastructure management overhead. CEO David James Clarke IV said this agility allowed the Praxis AI engineering team "to focus on application-level innovation." He named four features the team released: multi-agent workflows, real-time conversational voice, proactive trigger APIs and data insight dashboards.